A logistics planner wants faster answers but hesitates to turn the dial down. He fears that asking the newer model to do less planning would leave him worse off than the older models he used to run at full strength.

Anthropic reported a relevant result in its July 16, 2026 article on Claude Fable 5 in Claude Cowork. In Anthropic's testing, Claude Fable 5 at lower effort often matched or exceeded the performance of earlier models at their highest effort levels. Effort is a setting: at higher effort Claude Fable 5 plans more before starting and checks in more during a run, and at lower effort it responds faster. The finding is Anthropic's own and says "often," so it does not cover every task. Anthropic still advises higher effort for complex or multi-step projects meant to be completed from beginning to end.